**No email arrived after accepting the BAA. Could our encryption key be related?**

*Some context: the organization is on Claude Models on Google Cloud (Anthropic managed), and one of its workspaces uses our own Google Cloud KMS key. I expected a confirmation email at our setup address.*

Yes, the key can explain it. Normally Anthropic emails a record to the account setup address when you accept its Business Associate Agreement (BAA). If any workspace in the organization has a customer-managed encryption key (CMEK), Anthropic might not send that email. One workspace with such a key is enough for this to apply.

You can get the document without the email. After accepting, open the Claude Console and download the BAA from the **HIPAA compliance** card.